**Q: Does the inbox-manager digest list every receipt and newsletter it filed away? I figured it would, so I could check them.**

It doesn't itemize them. In Anthropic's Small Business plugin, the "Handled" section of the inbox-manager skill's email digest is a single count with categories. The skill's made-up example shows 48 handled emails broken down this way:

```
26 receipts · 11 newsletters · 7 shipping · 4 platform notices
```

The section ends with a fixed suffix so that the business owner knows what "handled" means: "filed and archived — nothing needs you; ask to see any category." You can still check the mail, because that suffix invites you to ask for any category, such as the receipts.